While freeing memory, Marco, a mobile developer, killed the process of a background Claude Code session. He knew Claude Code had locked that session's git worktree, its separate checkout of the repository, and he started writing a script to unlock such folders after every crash.

He doesn't need the script. Claude Code's periodic sweep, the automatic cleanup of subagent and background-session worktrees, releases a lock that Claude Code set for a session whose process has exited. A killed background session therefore doesn't leave its worktree locked forever.

The release covers only locks that Claude Code placed. Marco also has an experimental worktree that he locked by hand with `git worktree lock`, and the sweep never releases a lock of that kind. It stays in place until he removes it himself with `git worktree unlock`.